Only two of four materiality categories carry a dollar figure in the litigation portfolio rollup. Reserved and Disclosed show a count plus total midpoint exposure, whereas Monitored and None show a count alone. Those midpoints come with a warning that they are rough and must be labeled that way. The same rollup tables matters across six stages (pleadings, discovery, dispositive motions, trial prep, settlement, appeal). It is produced by the `/portfolio-status` skill of the litigation-legal plugin in Anthropic's claude-for-legal repository.